**400 errors without the `fallback_credit_token:` prefix**

A 400 error lacking the `fallback_credit_token:` prefix, returned on a retry in Claude's fallback credit beta (`fallback-credit-2026-07-01`), is the fallback model's own validation and has nothing to do with the token. Every token error begins with that prefix. Token errors are 400 `invalid_request_error` responses unless stated otherwise for a particular one; `fallback_credit_token: redemption temporarily unavailable`, for example, is a 529 `overloaded_error`.